**My notes say 1,000 RPM and a 200,000 queue for Claude's Message Batches API, but we were just moved up to the Build tier. Are those still right?**

Those are the Start tier figures, so update your notes. On the Build tier, the Message Batches API allows 2,000 requests per minute (RPM) and up to 300,000 batch requests in the processing queue at once. The maximum of 100,000 batch requests per batch carries over unchanged. A batch request means one part of a Message Batch, and it occupies the queue until the model has successfully processed it. All models share these batch limits, and they represent maximum allowed usage rather than guaranteed minimums.